**Briefing: Partner Products in the Claude Marketplace**

**What the category is.** "Buy agents and products" is the part of the Claude Marketplace where customers purchase Claude-powered software from Anthropic's partners. The range includes legal, finance and engineering tools.

**Commercial point.** These tools can count toward a customer's existing Anthropic commitment.

**Building and running software.** Two listings address this area, and the descriptions below are the listings' own claims.

- Grok Build is pitched as a platform for building an "AI software factory." Its listing calls it "trusted by the world's most demanding engineering organizations."
- Datadog Agent Observability is presented as a way to ship and run production-grade AI agents across the entire app stack.

**Security.** Three listings cover security, and each describes a different target.

- Checkmarx deals with vulnerabilities. Its listing offers Claude-powered agents, built for security and engineering teams, that find, prioritize and fix vulnerabilities faster.
- Chainguard deals with the software supply chain. It describes itself as "the trusted source for open source" and says it is built for engineers and AI agents.
- Cyera deals with what an AI system can see and do. Its listing says it secures agents "from the data layer up."

**Reading across the five.** AI agents figure in four of these descriptions in different roles. Datadog's product is for shipping and running them, Checkmarx supplies them as the tool that handles vulnerabilities, Chainguard names them among its intended users, and Cyera treats them as the thing to be secured.